The head of a genomics group is willing to let an AI assistant handle a very large analysis, but she does not want it touching machines she hasn't approved, and she does not want to move the work onto unfamiliar infrastructure. Anthropic describes a sequence for this in Claude Science, its research app released in beta on June 30, 2026. When an analysis is large, Claude first drafts a plan. It then asks before it reaches new resources, which gives her a say at that point. Finally, it submits the job to the compute her lab already uses, either the lab's own HPC (high-performance computing) cluster over SSH or a Modal account.